**What do I send Claude when a shell command or file edit fails?**

*Right now my loop just throws an exception and the whole conversation stops, which feels heavy-handed for something like a bad file path. I'm using the bash and text editor tools on the Claude API.*

Report the failure to Claude as a tool result. For both tools (`bash_20250124` and `text_editor_20250728`), return a `tool_result` block that has the error text in `content` and `is_error` set to `true`:

```json
{"type": "tool_result", "tool_use_id": "...", "content": "<error text>", "is_error": true}
```

The `tool_use_id` identifies the call that you are answering. Sending the error this way lets Claude recover. One typical case is a `str_replace` edit whose `old_str` matched nothing or matched several times.